The sample checklist in Claude Code Action's "Custom PR Review Checklist" workflow, found in the solutions guide `docs/solutions.md`, has four sections: Code Quality, Testing, Documentation and Security. It is meant to hold team-specific criteria. For posting results, the workflow allows two tools through `claude_args`: the inline comment tool and the `gh pr comment` command.

```yaml
claude_args: |
  --allowedTools "mcp__github_inline_comment__create_inline_comment,Bash(gh pr comment:*)"
```